**Q: Account research in the Common Room plugin only covers companies we already have in Common Room, doesn't it?**

No. When a company isn't in Common Room yet, the Common Room plugin's `account-research` skill finds it in Prospector, which holds Common Room's data on net-new companies.

The skill handles four patterns: full overviews, targeted questions about particular fields, honest responses when data is sparse, and answers that combine data from Common Room's MCP server with LLM reasoning. It includes web search for recent news and scopes itself automatically to "My Segments," which keeps queries defaulting to the user's territory. It also maps the buying committee and suggests candidates for the gaps. A request such as "who's on the buying committee at [company]" triggers it.